**Q: I read that the Primary Owner gets skipped by SCIM in Claude. So I figure that account can also keep signing in without SSO as our fallback?**

Those are two separate rules, and the exemption covers only one of them. The Primary Owner of a Claude organization is exempt from SCIM reconciliation, so directory syncs preserve its membership and role. It is not exempt from single sign-on (SSO) enforcement at sign-in. SSO enforcement is applied by email domain, so a Primary Owner whose email address is on an enforced domain must authenticate through SSO.